When `prefix_diff.py`, the Python script that diffs captured Claude API requests, notes that it did not compare from the start of `messages`, the older messages were skipped on purpose. The API's preserved-thinking check, which validates replayed `thinking` blocks on Claude Fable 5.1, Claude Opus 5.5 and other supporting models, disregards them in the same way. The cut-off is the last threshold compaction block: the check on `messages` begins again there, and the API's own threshold compaction never counts as an edit.